# How Claude Tag signs AWS requests without exposing keys

AWS service APIs such as S3, Lambda, and DynamoDB expect requests signed with Signature Version 4. In Claude Tag, a custom connector with the **AWS SigV4** credential type handles this. The signing is done by Agent Proxy, which applies the stored credential to each outbound request at the boundary. Neither the model nor the sandbox that Claude works in holds the keys.

A signature needs a service and a signing region, and Agent Proxy reads both from the hostname. From `lambda.us-east-1.amazonaws.com`, which follows the pattern `service.region.amazonaws.com`, it gets Lambda and `us-east-1`. It also handles S3 virtual-hosted-style endpoints such as `my-bucket.s3.us-east-1.amazonaws.com`, and hosts with extra parts ahead of the service name when the region is the last part before `amazonaws.com`, such as the Amazon ECR API host `api.ecr.us-east-1.amazonaws.com`. Certain region-less hosts also qualify. A request to any other hostname fails before it reaches AWS.

Claude can call the endpoint with `curl`, an AWS SDK, or the AWS CLI. Because the sandbox contains no real AWS credentials, the SDK or CLI signs with placeholder values. Agent Proxy removes that placeholder signature and signs again with the stored credential before the request leaves for AWS.

The request that arrives at AWS has to match the one Agent Proxy signed. A proxy or gateway of your own between Anthropic and AWS breaks that match if it adds, strips, or reorders headers, or re-signs the request, and AWS answers with `SignatureDoesNotMatch`. The connector's **Allowed websites** field, which lists the hosts the credential is sent to, should therefore name the AWS endpoint directly.